A build-repair tool in Go gives Claude web search and a shell through the Claude API. Searches happen with no extra code, yet the shell commands Claude asks for never run, and the developer suspects a bug.

The behaviour follows from where each Anthropic-defined tool executes. Web search and code execution are server-executed, so the developer's program does not run them. Bash and text editor are client-executed: Claude's request arrives as a `tool_use` block, and the developer's code handles it locally.

With the Anthropic Go SDK, the repair tool therefore needs a handler. When `resp.StopReason` equals `anthropic.StopReasonToolUse`, it finds each `anthropic.ToolUseBlock`, runs the requested command itself, builds the answer with `anthropic.NewToolResultBlock(block.ID, result, false)`, and sends it back inside `anthropic.NewUserMessage`. File edits requested through the text editor tool need local handling in the same way.